**Ask the platform team: "The package only has one instruction file" (Claude Managed Agents, beta)**

*Our agent runs in a cloud environment, reads a community package, and then files changes in our tracker. I read the package's `AGENTS.md` and it is two lines long. Are we fine? — Cautious in Build Tools*

Look at what those two lines reference. In a cloud environment, reading a file with `read` can load `CLAUDE.md` and `AGENTS.md` files as instructions. A line such as `@docs/setup.md` loads that file as well, and the chain can continue up to five references deep. A reference may point anywhere in the sandbox, for example `@/etc/hosts`. Short of disabling `read`, no setting turns this off.

A package that outsiders can write is untrusted input. Your tracker tool writes data, which makes it a powerful tool, in the same class as `bash`, `write`, `edit`, `web_fetch`, `web_search` and any tool that uses a credential. Text from the package can tell the agent to use it.

Since your agent has to read that text and also act, choose one of three recommended designs:

- **Human approval.** Set `always_ask` on the tracker tool, and a person approves each call.
- **One narrow custom tool.** Your application runs it, validates the input and keeps the credential. A support agent that reads customer tickets is built this way instead of being split.
- **Reading split from acting.** The work is divided across three agents in one multiagent session. Those agents share the sandbox, its files and the vault credentials, so the split separates only their tools and conversations.